# Exercise: find four departures from the MCP tunnels quickstart

A Windows developer typed these notes from memory while setting up MCP tunnels (Claude Platform, research preview) with Docker Compose. Each note differs from the quickstart.

1. "Proxy config goes in `@'...'@`, Compose file in `@"..."@`."
2. "Route: `echo: http://localhost:8080`."
3. "All three images are pinned by digest."
4. "In PowerShell: `docker compose logs mcp-proxy | grep "Registered tunnel connection"`."

## Answers

**1.** The here-strings are swapped. The proxy config includes `$env:TUNNEL_DOMAIN` and is written from `@"..."@` into `Set-Content -NoNewline -Encoding ascii -Path config/mcp-proxy.yaml`. The Compose file comes from `@'...'@` into `Set-Content -NoNewline -Encoding ascii -Path docker-compose.yaml`. The resulting files match the macOS and Linux ones.

**2.** The key is right, since `echo` is the subdomain Claude calls, but the target is wrong. The route should be `echo: http://hello-mcp:9000`, built from the sample server's Compose service name and the port `hello_server.py` listens on.

**3.** Two images use `@sha256:` digests, namely `cloudflare/cloudflared` and `us-docker.pkg.dev/anthropic-public-registry/images/mcp-proxy`. The `hello-mcp` service uses the tag `python:3.13-slim` with the command `sh -c "pip install --quiet mcp && python hello_server.py"`.

**4.** `grep` belongs to the macOS and Linux commands, and the phrase is paired with the wrong container. The PowerShell checks are:

```powershell
docker compose logs mcp-proxy | Select-String "route configured"
docker compose logs cloudflared | Select-String "Registered tunnel connection"
```